**Where are `xhigh` and `max` in Foundation Models?**

*I use `xhigh` effort with Claude elsewhere. Are the top two levels unavailable from Apple's framework?*

They're available, though Apple's Foundation Models framework has no names for them, since its named reasoning levels stop at high. Claude for Foundation Models, the beta Swift package for OS 27, gives you two routes.

For a single request, pass a custom reasoning level that names the Claude effort, `.custom("xhigh")` or `.custom("max")`. It maps directly to that effort level. For all requests, pin the level on the model:

```swift
ClaudeLanguageModel(name: .opus5_5, auth: auth, fixedEffort: .xhigh)
```

A pinned `fixedEffort:` overrides per-request hints. Either way, use only a level the model accepts. Each `ClaudeModel` declares its accepted levels, and some models take no effort at all.